**When PR Steward lacks a bundle's credentials**

If credentials saved in a Claude Tag bundle (a named set of access such as connectors and allowed domains) aren't reaching PR Steward, look at where the bundle applies. One condition has to be met for PR Steward to receive them: its dedicated switch on that bundle must be turned on. On claude.ai, go to **Organization settings > Claude Tag**, choose **Bundles** under **Claude's access**, open the bundle, and check the **PR Steward** switch listed under **Where it applies**.